**Q: Which Zoom Marketplace endpoints send notifications from an app and read a user's custom fields?**

To send app notifications, the Zoom Marketplace API has `POST /app/notifications`, whose operation ID is `Sendappnotifications`. To get a user's custom field values, it has `GET /marketplace/app/custom_fields`, whose ID is `getCustomFieldValues`. Watch the prefixes: the notifications path begins with `/app`, without the `/marketplace` prefix that the custom fields path carries. Both operations are under the App tag in the Zoom plugin's Marketplace reference, found in Anthropic's knowledge-work-plugins repository, and both use the base URL `https://api.zoom.us/v2`. Check each operation's Zoom API Hub page for its exact scopes before implementation.